**I need to get rid of an old credential in one of our Claude Tag Bundles, but the delete call is refused with a 403. How else can I remove it?**

Check `error.details.error_code`. If it reads `claude_tag_credentials_not_enabled`, the Claude Tag API (beta, Claude Enterprise only) rejected the deletion because your organization can't use the credential endpoints. The message looks like this:

```text
Bundle Credentials are not enabled for this organization; an organization owner can delete the credential in claude.ai
```

The credential can still be removed through claude.ai. Ask an organization owner to delete it there.